**The shape of an image part (Claude with Amazon Bedrock, Python)**

An image part for Claude on Amazon Bedrock is a dictionary with an `image` key. Inside it, `format` names the file type and `source` holds a `bytes` key with the raw image data. The part sits beside a text part in the user message. In this Python example, `add_user_message` is the helper that the Claude Academy course "Claude with Amazon Bedrock" uses to add a user message to the `messages` list.

```python
with open("image.png", "rb") as f:
    image_bytes = f.read()

add_user_message(messages, [
    {
        "image": {
            "format": "png",
            "source": {"bytes": image_bytes}
        }
    },
    {"text": "What do you see in this image?"}
])
```